**How to start a Zoom Meeting SDK integration in Unreal Engine**

The Meeting SDK Unreal Guide, part of the partner-built Zoom plugin for Claude in Anthropic's knowledge-work-plugins repository, gives three numbered pieces of practical guidance for working with the Unreal Engine wrapper of the Zoom Meeting SDK.

**Step 1: check versions first.** The guide's instruction is "Validate wrapper version alignment before coding." This check comes ahead of any implementation work. As a point of comparison, the guide itself was validated against the local package `zoom-meeting-sdk-unreal-engine-6.1.5-full` (`UE v5.4.3`), which included a sample project.

**Step 2: check where each method exists.** The wrapper has a C++ side and a Blueprint side. For a method that the integration needs, the guide says to confirm its availability in the C++ wrapper against its availability in the Blueprint wrapper.

**Step 3: look up behavior in the native references.** According to the guide, the wrapper's documentation should be treated as mapping docs. After finding a method there, the developer cross-checks how it behaves against the Meeting SDK Windows/native references, which the guide points to for base semantics.

Taken in order, the steps settle three separate questions: whether the wrapper version lines up, which of the two wrappers offers a given method, and what the underlying SDK call does.